An escape-room booking bot lets Claude call a function that reserves a time slot. The developer added `strict: true` to that tool, and is now filling in the bot's README, which has a short line per feature on what Anthropic keeps. The line for this setting is still blank.

Putting `strict: true` on a tool enables strict tool use. It runs through the same grammar pipeline as structured outputs, the Claude API feature that makes a response follow a JSON schema, so the two share one set of zero data retention (ZDR) terms. Eligibility is qualified:

- Prompts are not stored, and neither are Claude's outputs.
- Only the JSON schema is cached, for up to 24 hours since last use.
- Covered Models are subject to restrictions.

The README line can therefore repeat the structured outputs terms for the reservation tool.